# How to turn on skill and plugin scanning for a Claude Enterprise organization

Skill and plugin scanning checks third-party skills and plugins for malicious content when they are uploaded or edited. It is an Enterprise plan feature, and it may already be running: Enterprise organizations that had not chosen a setting before October 2, 2026 have it on by default.

## Enable it for the organization

An Owner or Primary Owner does this if the setting is off.

1. Open **Organization settings > Plugins & skills** (claude.ai/admin-settings/skills).
2. Select the "Policy" tab.
3. Turn on **Skill and plugin security scanning**.

From then on, each new upload or edit of a skill or plugin is scanned automatically, and there is no extra cost. The setting takes effect across the whole organization.

## Know what happens to existing items

Enabling the setting does not reach back to skills and plugins that were in the organization beforehand. Those items are not scanned, and they continue to work, so the change won't interrupt anything people already rely on.

## Refine it with custom roles

Organizations that use custom roles can define more precisely who scanning applies to. While creating or editing a custom role, turn on the **Skill and plugin security scanning** capability for each role that should have access to skill scanning.

## Check the results

Every scan ends in pass, warn, or fail. Admins can look up the result for an individual skill or plugin on the same **Plugins & skills** settings page, under the "Inventory" and "Requests" tabs.